**Design note: one weather assistant, two modes of tool calling**

This assistant uses the Claude API through the Python SDK with Claude Opus 5.6 (`claude-opus-5-6`) and a `get_weather` tool. It has a comparison mode and a step-by-step mode, which want opposite things from parallel tool use, the ability to request several tools in one response.

**Comparison mode.** Here the application writes the user message from a list of cities, so the wording is ours to choose. We avoid the pattern "What's the weather in Paris? Also check London." and generate "Check the weather in Paris and London simultaneously." The most explicit template is "Please use parallel tool calls to get the weather for Paris, London, and Tokyo at the same time." These phrasings encourage parallel calls within the specific message that contains them.

**Step-by-step mode.** Each response should request no more than one lookup. The request is the standard one with a single added argument:

```python
response = client.messages.create(
    model="claude-opus-5-6",
    max_tokens=1024,
    tools=tools,        # the get_weather definition
    tool_choice={"type": "auto", "disable_parallel_tool_use": True},
    messages=messages,
)
```

Under the `auto` type, the flag sets a ceiling of one call and no floor, so the handler accepts text-only replies too.

**Possible model change.** We considered Claude Fable 5.1, which may make fewer parallel calls than earlier models. That reduction is most visible in long agent loops with implied reads, such as computer use, bash and text editor harnesses, and custom coding agents, where a batching instruction is the remedy. Our assistant uses standard function calling, which the change doesn't affect.